**Worked example: taking an async tool loop to TypeScript**

A team wants a TypeScript coding agent with a `run_tests` tool that takes minutes. They choose async tools on the Claude Messages API, so the agent replies to the call with a `"running"` `tool_result` and sends the outcome once the tests end.

They begin with the docs tutorial "Build an async tool loop", adding `?sdk_languages=typescript` to its URL. TypeScript is one of eight languages covered, along with Python, C#, Go, Java, PHP, Ruby and Rust. The program comes in five parts, and they copy those into one file in sequence.

Next they compare it with their requirements. Like the Python reference loop, the tutorial program omits progress updates, additional user messages, recovery from requests that fail past the SDK's retries, the cases for server tools, the MCP connector and programmatic tool calling, and settings like `thinking` and `fallbacks`. The team's agent is a chat product, so additional user messages come first.

The starting design sends one user message. In the Python reference loop, the function `add_results` rebuilds the last message and expects only results there. The team therefore queues user text separately and has their result-adding code compose each `user` message, placing the text behind the tool results. They also make incoming text interrupt waiting, whether the agent is holding a `wait` call unanswered or is idle after Claude ended its turn with tests still running.

One more task remains for their own tools, because the tutorial's programs leave it to the developer. If `run_tests` can't start, or one of their quick tools throws an error, the agent answers that call with a `failed` result and the loop continues.